**`SUMMARY_PROMPT`: the structured compaction prompt**

`SUMMARY_PROMPT` is the instruction that the Claude Cookbook's Python chat compaction example (November 2025) sends to Claude when history must be replaced by a summary. It requests a continuation summary in five sections, wrapped in `<summary></summary>` tags, that is concise but complete and allows immediate resumption. An abridged version follows, with the opening shortened and the bullet points under each heading left out:

```python
SUMMARY_PROMPT = """... Your summary should be structured, concise, and actionable. Include:
1. **Task Overview**
2. **Current State**
3. **Important Discoveries**
4. **Next Steps**
5. **Context to Preserve**
Be concise but complete—err on the side of including information that would prevent duplicate work or repeated mistakes.
Write in a way that enables immediate resumption of the task.
Wrap your summary in <summary></summary> tags."""
```